**Setting up observability for a Claude API service. I already track 4xx/5xx rates. Do refused requests need their own metric?**

They do. A refusal happens when a safety classifier, a check that runs on requests and responses, declines a request. It arrives as an HTTP 200 response with `stop_reason` set to `refusal`, so error rates don't include it.

Keep two counters. Log every refusal in the first. In the second, log every response served by a fallback model, meaning another model that received the same request after the refusal. Then alert on the gap between the two counts. For example, 50 refusals against 42 fallback-served responses leaves a gap of 8, and that difference is the number your alert should watch.